**The fallback model replied, but I can't find a `fallback` block. Bug?**

*My logging for Claude API server-side fallback counts `fallback` blocks, since I thought every fallback answer includes one. Now I have a turn from the fallback model without any.*

Not every such turn carries the block. With server-side fallback (beta `server-side-fallback-2026-07-01`), `fallback` blocks give the category of each refusal. Here there was no refusal to report: sticky routing sent the turn straight to the fallback model, so no model declined it.

To recognize these turns, check for the `fallback_message` entry. Logging that relies on `fallback` blocks alone will miss turns handled through sticky routing.